The Claude API returns the following error about how a request ends:

```text
messages.{i}: The final block in an assistant message cannot be `thinking`.
```

It occurs when the request closes with an assistant message whose last block is thinking, often left over from a response that was cut off. Two fixes exist. Add a `user` message after it, or remove the cut-off message and send the request again with a higher `max_tokens`.